Two moments cause a hook to run in one Claude marketplace plugin: the start of a session and the point just ahead of a tool call. The session-start moment belongs to the hook named SessionStart, while the moment before a tool call belongs to PreToolUse. Both hooks are included in the Glean plugin for Claude.